# Worked example: choosing a direction for an onboarding flow in Claude Design

Priya, a product manager, has used Claude Design to mock up an onboarding flow. Claude Design pairs a chat with a canvas: she describes what she wants, and Claude generates a working design beside the conversation. The first draft is usable, but she isn't sure that the welcome screen's layout is right.

**Step 1: Ask for options.** Priya doesn't guess at a fix. She writes, "Show me three variations of the welcome screen." Requesting 2–3 options is the recommended move when a direction is uncertain, since comparing alternatives is much faster than guessing.

**Step 2: Protect the current work.** None of the three convinces her, so she wants something very different. Claude Design has no version history yet, which means she can't rely on one to bring the draft back. She tells Claude, "Save what we have and try a completely different approach." Claude saves the current project and confirms where it is saved, so she can refer to the earlier iteration later in the conversation.

**Step 3: Ask for a critique.** With a layout chosen, she writes, "Review this screen for accessibility, contrast ratios, information hierarchy, and general usability." Claude can assess a design in all four areas, which makes it a design collaborator that gives feedback as well as a generator of screens.

**Step 4: Refine with specifics.** Priya turns the review into precise requests such as "Tighten the spacing between form fields to 8px," which gives Claude more to act on than "This doesn't look right."